The evaluator-optimizer workflow in the Claude Cookbook (December 2024) pairs a generating LLM call with an evaluating LLM call in a feedback loop. Two signs show that a task fits it well. First, the LLM's responses can be demonstrably improved when feedback is provided. Second, the LLM can provide meaningful feedback itself. The first sign concerns the generator's role in the loop and the second concerns the evaluator's role.